**Q: So sometimes the assistant makes a file itself while using a tool. Does Anthropic's Compliance API have a way to fetch those?**

It has a dedicated pair of endpoints under `generated-files` for files the assistant created via tool use. The reference calls them Claude-generated files and identifies each one with `{claude_gen_file_id}`.

```
GET /v1/compliance/apps/chats/generated-files/{claude_gen_file_id}
GET /v1/compliance/apps/chats/generated-files/{claude_gen_file_id}/content
```

The first returns the file's metadata, and the second downloads its binary content. These routes are distinct from `/v1/compliance/apps/chats/files/{claude_file_id}`, which handles files referenced in chat messages.